Picking up an old chat after an import into Claude Desktop on Claude for Government takes one confirmation per conversation. You type your message and send it, and the app asks you to confirm before it goes on. Chats copied from the Claude for Government Web app and chats brought over in a zip file from another computer both get this check. The prompt is titled **Resume imported session?**, and the button that lets you carry on is **Trust and resume**.